**Workspace membership and Claude API federation rules**

Create Federation Rule (`POST /v1/organizations/federation_rules`) in the Claude API does not check whether the target service account belongs to a workspace. The check happens at token exchange, which resolves a single enabled workspace per call and is rejected unless the service account is a member of it. A service account is implicitly a member of the default workspace. The requirement covers rules enabled via `workspace_ids` or `applies_to_all_workspaces`. Rules that carry only the legacy `workspace_id` binding do not enforce it.